**A value in the body with no matching parameter header**

When a mirrored tool argument shows up in an MCP request body but its `Mcp-Param-{Name}` header does not, the server has to refuse the call, and the client that sent it is considered non-conforming. The refusal pairs status `400 Bad Request` with JSON-RPC code `-32001`, and an invalid custom header earns the same pair. That code is `HeaderMismatch`, and the rule is SEP-2243's handling of `x-mcp-header` parameters on the Model Context Protocol's Streamable HTTP transport. Created 2026-02-04 and now Final, the proposal excludes subsequent protocol revisions.